`reporting-quality-pulse` is the Quality Supervisor component that builds a visual "Quality Pulse" report card for a Qase project. The plugin's Claude marketplace listing describes the output as a styled HTML card. The user chooses the period it covers, which can be daily, weekly, biweekly, monthly, a sprint or a custom date range.